# Pull request: stop rebuilding `tools` in the middle of a conversation

**Problem.** Our agent on `claude-fable-5-1` (Claude API, preserved thinking) regenerated its `tools` list during conversations. That altered content ahead of existing thinking blocks and produced the 400 error "The block is bound to a different conversation." We have been covering it by sending `thinking.block_binding.prefix_mismatch_behavior: "drop_block"` everywhere, with the beta header `thinking-binding-controls-2026-08-01`, so that the API drops invalid thinking.

**How the cause was located.** The error text named `tools`, as it can do for the thing that changed. To find the code responsible, I ran `claude update`, then opened Claude Code in this repository and ran `/claude-api preserved-thinking-migration`.

**Changes**

1. The rebuild is gone. Left in place, it could give new conversations the same error. Updates are now sent at the end of the conversation, making the integration append-only.
2. Each running conversation is pinned to the `system` and `tools` of its last successful request.
3. The global `"drop_block"` switch becomes a flag saved with each affected conversation. The API doesn't carry the setting between requests, and saved conversations still hold the old change after this merges, so the flag is applied to every later request. It is cleared when the invalid blocks have left the history.

**Why not keep the global switch?** `"drop_block"` isn't meant to hide a change that the code keeps making. When something shifts on every turn, each turn loses the thinking from earlier turns and the added cost repeats. After this merges we use it for two things only: keeping existing conversations going while they hold the change being fixed, and planned drops, such as after our own summary.